Analyzing every randomized participant yields what FDA-Clinical-Protocol-Template.md calls the Intention-to-Treat (ITT) Analysis Dataset. Limiting the group, for example, to those who took at least one dose of the study intervention and/or who have a particular amount of follow-up outcome data yields a Modified Intention-to-Treat Analysis Dataset. Both appear under 9.3 Populations for Analyses in that template, an asset of the clinical-trial-protocol skill in the anthropics/healthcare repository.